Setting `"disable_parallel_tool_use": true` limits Claude to at most one tool per Claude API response. Without it, Claude may request multiple tool calls in a single response. The flag is written inside `tool_choice`, the object that controls when tools are used, and any `tool_choice` value can carry it. Models that reject forced tool use, such as Claude Opus 5.6, still return a 400 for the `any` and `tool` types, so pair the flag with `auto` there.

```json
"tool_choice": {"type": "auto", "disable_parallel_tool_use": true}
```